**Should users be able to remove an automatically installed plugin?**

That question picks the `installationPreference` of a Claude Desktop on 3P plugin marketplace. If removal and disabling must be blocked, the value is `"required"`. If a user's uninstall should stick, while current and future plugins still arrive automatically, the value is `"auto_install"`. Two caveats cover both. Claude Desktop skips any plugin whose archive has no `sha256`. Certain marketplaces, such as a `url` marketplace on a public host, also fall back to `"available"` (users install plugins themselves) when they aren't pinned to an exact version.